Merge decisions in a Model Context Protocol (MCP) group involve a Maintainer even when the group's leader does not hold that status; in that case the leader works with someone who does. The arrangement applies because a person can head a working group as Lead, or an interest group as Facilitator, without being a Maintainer. Leading a group also counts toward advancing to Maintainer.